Refusals and fallback is the Claude Platform topic that covers classifier refusals, and it is relevant to applications built on Claude Fable 5. The tool it offers is the `fallbacks` parameter. With `fallbacks`, a developer handles a classifier refusal by having the request retried on another Claude model. Claude Fable 5 is Anthropic's legacy Fable model, identified on the Claude API as `claude-fable-5`.